**Finding out which Slack channels have picked up Claude**

Marcus leads internal tools at a publisher on an Enterprise plan. He is planning training sessions and wants to know which teams have begun working with Claude in Slack. So far he has been sending a survey and updating a spreadsheet by hand.

Claude in Slack is handled by Claude Tag, and the Claude Code 2.1.340 release (December 8, 2026) added a record for it in the Compliance API. The record is made when Claude is first added to or used in a Slack channel, and it carries Slack IDs. Marcus can read those records from the Compliance API to see where Claude has appeared.

Two limits apply. The addition was for Enterprise plans, and the record marks the first time that Claude is added to or used in a channel.